**Open async tool calls and mistaken results**

An open async tool call, one whose result hasn't arrived yet, carries a specific risk in Claude Managed Agents (beta, header `managed-agents-2026-04-01`). Async tools are called from the agent's scripts, and during that window the agent might take untrusted outside text, such as an email another tool returned, for the open call's result. For that reason, the agent's reading of a result shouldn't be what holds back a risky step.